For one mixed stream of all participants as mono L16 (PCM) audio at 16kHz, sent every 20ms as MEDIA_CONTENT_TYPE_RTP content, five Zoom RTMS fields take the value 1 and `send_rate` takes 20. The five are `content_type`, `sample_rate`, `channel`, `codec` and `data_opt`. The RTMS media-types reference in the Zoom plugin for Claude gives this combination as its audio example, named `audioParams`:

```javascript
const audioParams = {
  content_type: 1,
  sample_rate: 1,
  channel: 1,
  codec: 1,
  data_opt: 1,
  send_rate: 20
};
```